**CMS collections and the Webflow plugin for Claude**

CMS collections in Webflow are the databases behind repeating content such as blog posts and case studies; CMS stands for content management system. The Webflow plugin for Claude can set up these collections and restructure them, and it can then write and update their items in bulk. Its Claude marketplace listing calls this capability "Manage content at scale."